Top-level `cache_control` is the request setting that turns on automatic prompt caching for Claude. On Amazon Bedrock's `bedrock-runtime` endpoint it isn't accepted, and a request that includes it returns a 400 error. Explicit cache breakpoints must be used on that endpoint instead. The rule affects every Bedrock request to Claude Fable 5.2 and Claude Mythos 5.2, since Bedrock serves those models through `bedrock-runtime` alone.